**Q: We've built up a pile of old files through the Claude API and I'd like to clear some out. Which call removes one?**

Use the Delete File operation of the Claude Files API, which is a DELETE request to the file's own path:

```
DELETE /v1/files/{file_id}
```

Replace `{file_id}` with the identifier of the file you want gone. The path is identical to the one used for Get File Metadata, so the method matters: GET on `/v1/files/{file_id}` reads the file's metadata, and DELETE on it removes the file. Deleting is also the remedy when an upload fails with `storage_quota_exceeded`, the error for an exhausted organization storage quota.